**Which rule applies? Running an eval hill-climb under a latency goal**

Two methods meet when the aim is a faster Claude-powered app. The *latency search* measures model, effort and thinking together, then tests other changes in combination on the best results. The *eval hill-climb loop* makes a single change per round on a fixed case set. Where their rules conflict, follow the latency side.

| Question | Answer under a latency goal |
|---|---|
| How are model, effort and thinking picked? | By the latency search, which measures them jointly. |
| What is the loop for? | Keeping saved state, and climbing prompt-text changes after model and effort are fixed. |
| How much quality must hold? | The bar set for the latency work. "Within noise of baseline" matches it only when no bar was given. |
| What concurrency do timed runs use? | A fixed one, not a maxed-out one. |
| What else carries over from the latency work? | Its set-aside tasks and its final re-run. |
| What goes in a row's `latency_s`? | The task's value on the wait being optimized. |
| Which number decides a comparison? | The chosen percentile, computed from `results.jsonl`. |

The last two rows need detail. For time to finish, `latency_s` is the seconds taken by the whole task, so an agent task that makes four calls reports the full duration. For a first-token metric, the same task reports only the first call's value. The report then displays a latency column, but that column is a mean. If the target is a percentile, calculate it from the rows for each configuration and compare those results.